**Claude Code said my plugin marketplace is "blocked by enterprise policy" and then printed `Allowed sources:` with a few entries. So IT put my marketplace on a blocklist, right?**

That detail points the other way. Claude Code's managed settings have two controls for marketplace sources: `strictKnownMarketplaces` is an allowlist, and `blockedMarketplaces` is a blocklist. When the `Marketplace source '<source>' is blocked by enterprise policy` message includes `Allowed sources: <list>`, the block comes from the `strictKnownMarketplaces` allowlist rather than from the blocklist. Your source was refused because it isn't among the permitted ones.

Knowing this changes the request you make. Ask your administrator to allow your source in `strictKnownMarketplaces`, or add one of the sources that the message already lists as allowed.